Rosa runs strategy for a small furniture importer and wants to know how big the market for office seating is. Her usual routine takes a week: she collects figures in a browser, works them out in a spreadsheet, and then rebuilds everything as slides. She has a folder of old sales data but no idea whether it is enough to start from.

Claude Cowork fits this job because it runs market sizing end-to-end. Cowork is a workspace in Claude, and on a sizing task it does the research, performs the analysis and produces formatted deliverables. Rosa has two ways to begin. She can feed Claude her existing research or company data as a starting point, or she can supply nothing and let Claude work from scratch. Either way, one task covers the whole path from question to finished files.